**Q: Per-token prices by model in the Claude Code ROI guide?**

The Claude Code ROI guide in the anthropics/claude-code-monitoring-guide repository listed API prices for three models, each given per million input tokens and per million output tokens. Haiku 3.5 was listed at $0.80 for input and $4.00 for output, and the guide called it the fastest and cheapest option. Sonnet 4 was listed at $3.00 for input and $15.00 for output, described as balanced performance. Opus 4 was listed at $15.00 for input and $75.00 for output, described as the most capable of the three. In each pair, the first number is the input price and the second is the output price.